If a Ruby program only needs the text of a streamed Claude response, it can print each piece through a helper instead of examining event types. The Anthropic Ruby SDK offers this alongside accumulation and SDK-specific events. These conveniences come from `anthropic.messages.stream(...)`, and the text iterator is `stream.text.each`.

```ruby
anthropic = Anthropic::Client.new
stream = anthropic.messages.stream(
  max_tokens: 1024,
  messages: [{role: :user, content: "Say hello there!"}],
  model: Anthropic::Model::CLAUDE_OPUS_5_6
)
stream.text.each { |text| print(text) }
```